**Q: I called `predict()` on my scANVI query model and got cell type names. I'd love some sense of how sure it is about each cell. I think there's a `soft` option that gives probabilities instead?**

There is. In the label transfer workflow shown by the scvi-tools skill, part of the bio-research plugin in Anthropic's knowledge-work-plugins repository, `scanvi_query.predict()` returns the predicted cell types, while `scanvi_query.predict(soft=True)` returns prediction probabilities. Taking the maximum probability for each cell with `max(axis=1)` gives the prediction score. Both results are stored in the `obs` of `adata_query`, the new data being annotated.

```python
adata_query.obs["predicted_cell_type"] = scanvi_query.predict()

soft_predictions = scanvi_query.predict(soft=True)
adata_query.obs["prediction_score"] = soft_predictions.max(axis=1)
```